`speed: "fast"` is handled in two ways by server-side fallback, the Claude API beta for retrying refused requests. On a `fallbacks` entry for a model with no fast mode, it returns a 400 error, like any invalid value on a supported field:

```json
{"model": "<model with no fast mode>", "speed": "fast"}
```

When the unsupported value is inherited from the request, the attempt runs at standard speed. That holds under both `server-side-fallback-2026-07-01` and `server-side-fallback-2026-06-01`.